Code review was the first workload one customer planned to shift off Opus once new cache read pricing made a Fable-class model economical for it. In that customer's tests, the newer model equaled or slightly beat Fable 5 while costing less per task. The customer, which is behind Devin, said it was therefore moving Devin's Opus 5 traffic to Claude Fable 5.1 on the day it launched.